**Session model in Claude Code**

The session model in Claude Code is normally the model you set, or the default for your account if you haven't set one. Two kinds of situations can put a session on something else. In an organization that controls models, admins can block models or set a default that overrides the model you saved. Claude Code can also switch to a fallback model when your model is unavailable or when a safety classifier flags a request. Running `/status` in the session reports the model actually in use.